**A race with one lap: why some stdin bodies never reach `ant`**

Every stage of a shell pipeline runs at the same time, which matters for Anthropic's `ant` CLI, the command-line client for the Claude API. When `ant` starts, it takes a single look at standard input, allows no more than 10 ms for data to appear, and ignores stdin entirely if nothing has come. A body that already exists at startup wins that race. A heredoc, a `< file` redirect and a here-string (`<<<"$body"`, available in bash and zsh) all belong to that group. A body still being produced by another program can lose it, which is why `cmd | ant ...` and `ant ... < <(cmd)` should not be used.

Losing the race has two outcomes. When the unread body was the only place a required field appeared, `ant` usually exits with a `Required flag` error. When no required field is missing, `ant` sends the request without the body and stays silent about it. The second case is harder to notice, since a successful call is no evidence that the body was included.

Separating the two steps removes the race. The program finishes first, its output is stored in a variable, and only then does `ant` start:

```sh
body=$(python3 gen.py) && ant beta:agents create <<<"$body"
```

The `&&` keeps `ant` from running when `gen.py` fails. One exception applies: a here-string can write its contents to a temp file, so a body with a secret in a required field is sent with `printf '%s' "$body" | ant ...` instead.